Update Session (`POST /v1/sessions/{session_id}`), a beta Managed Agents endpoint of the Claude API, defines five body parameters, all optional: `agent`, `budget`, `metadata`, `title` and `vault_ids`. The first four cover the agent configuration, the spend ceiling, the metadata and the human-readable title. The fifth, `vault_ids`, is not yet supported, so a request that sets it is rejected.